A developer building a configuration inventory for a holding company wants friendly error messages. She plans to show "typo in ID" or "no access" depending on what comes back when reading a subsidiary's Claude settings, but every failure looks identical.

That is intended behavior in the Claude Compliance API. `GET /v1/compliance/organizations/{organization_id}/settings` returns a 404 of type `not_found_error` in three cases: the `organization_id` is not one of the organizations the key covers, the `organization_id` is not a valid UUID, or the settings endpoint is not enabled for the parent organization. The message looks like this:

```text
organization `91012d09-e48b-438e-a489-1bebfd8fa6f9` not found in this organization's hierarchy
```

The body is deliberately the same in all three cases, so a 404 does not reveal whether an organization exists. Her tool cannot derive the cause from the response and should check the ID against List organizations.